**Incident review: the agent that kept working after Ctrl+C**

*Summary.* Rafael was following a Claude Managed Agents session in the terminal view of `ant beta:sessions connect` (`ant` CLI 1.32.0 or later). He saw the agent start editing the wrong set of files, pressed Ctrl+C, and went to a meeting believing that the agent had stopped. It had not.

*Cause.* Ctrl+C detaches the terminal from the session and does nothing more. Ctrl+D on an empty input line has the same effect. The session goes on running after either key. The key that stops a running agent is Esc, which sends a `user.interrupt` event.

*Recovery.* Rafael reattached with detail turned on from the start:

```bash
ant beta:sessions connect sesn_011CZkZAtmR3yMPDzynEDxu7 --verbose
```

Reconnecting loads the session's full history, so the activity he had missed was all there. The status bar, which indicates running, idle, or waiting for your approval, showed that the session was still running, and he pressed Esc. The transcript listed the messages and tool calls with each call's duration and outcome. Because of `--verbose` (short form `-v`), it also showed tool inputs and results, token usage, and status events, and the tool inputs told him which files had been touched. Ctrl+O shows or hides the same detail at any point without restarting the command.

*Changes to team practice.*

- Press Esc to halt the agent, and use Ctrl+C only to leave the view.
- Check the status bar before detaching.
- Toggle detail with Ctrl+O when a call's outcome alone does not explain what happened.